Henrik runs the office of a small architecture firm and likes the idea of an AI handling chores in the firm's web tools. His worry is simple: an assistant that can click buttons might do something consequential before he notices. So far he has dealt with the worry by doing every click himself.

Claude in Chrome, which lets Claude read, click and navigate websites in the Chrome browser, leaves those decisions with him. Its default behavior is to ask before taking a sensitive action. Henrik sees each such request and either approves or denies it, one at a time. Claude can see whatever he has access to on the web, so for sensitive sites he should also narrow what Claude can act on and review each proposed action before he approves it.